# Welcome note for a new Claude organization admin: owning the Linked billing setup

You have inherited the Admin role in our Claude organization, so the Linked billing setup is yours. Every step of it requires that role.

Linked billing is a beta feature in which each customer pays, through their own Claude organization, for the Claude usage that happens in our product. Customers can't link until we finish a one-time setup in the Claude Console. It is finished when the app has five things: a client ID, client authentication, an operator service account, a default workspace, and a decision on whether to get refresh tokens.

Confirm two more prerequisites first. Our back end needs an identity provider that issues it short-lived tokens for Workload Identity Federation. Our organization must also pay Anthropic directly for API usage, with prepaid credits or invoices. If we were billed through a cloud marketplace, we couldn't bill customers this way.

Registration starts at platform.claude.com/customers/oauth-apps:

1. Click **Create**.
2. Type the app's name and its redirect URI, the address in our product that receives the browser after a customer approves.
3. Check that **Bill and link to organizations** is selected under **What the app can do**. That option grants `billing:attribution`, the scope that lets the app bill customers.
4. Select **I accept Linked Billing Terms on behalf of** our organization, then click **Continue**.

Read the Linked Billing Beta Terms at anthropic.com/legal/linked-billing-terms before step 4, because the checkbox accepts them. Claude Platform OAuth, which the app runs on, falls under our agreement with Anthropic, such as the Commercial Terms of Service, together with the Service Specific Terms.